**Running the Managed Agents MCP server's Docker image**

The public hostname has to be declared when the TypeScript MCP server for Claude Managed Agents, from the anthropics/claude-quickstarts repository, runs with a host that is not loopback. Its Docker image is such a case, because it sets `HOST=0.0.0.0`, and setting that value by hand has the same effect. The hostname goes in the `ALLOWED_HOSTS` setting. Without it, the server stops with this message:

```
FATAL: HOST=… is not loopback, so ALLOWED_HOSTS is required
```